**Q: How does Anthropic's example represent a whole recorded demonstration, not just one action?**

It uses a `SavedWorkflow` Python dataclass. In Anthropic's pattern of recording a task and replaying it to Claude as context, each captured action is a `WorkflowStep`, and `SavedWorkflow` gathers them in its `steps` list. It also holds an `id`, a `name`, an optional AI-generated `description`, an optional `start_url`, `created_at` and `usage_count`. Only `id` and `name` lack defaults.

```python
@dataclass
class SavedWorkflow:
    id: str
    name: str                                # e.g. "Submit expense report"
    steps: list[WorkflowStep] = field(default_factory=list)
    description: Optional[str] = None        # AI-generated summary of the workflow
    start_url: Optional[str] = None
    created_at: float = 0.0
    usage_count: int = 0
```